Access to self-hosted Claude Managed Agents comes through a request to your Anthropic account team. Membership in a Claude Console organization that already has access is the other path: sign in to the Claude Console at https://platform.claude.com and switch to that organization. Features of the self-hosted server, such as agent identity tokens and secret manager storage for vault credentials, are part of this access-controlled offering.